Zero data retention (ZDR) eligibility extends to getting answers from Claude that point back to supporting passages in your documents. The Claude API feature that produces those pointers, citations, is marked as ZDR eligible. The marking is not unconditional, because Covered Models are subject to restrictions, so a developer relying on ZDR should check whether the chosen model is a Covered Model.